**Q: What does a `BetaToolUsesKeep` object look like, and is zero allowed as its number?**

`BetaToolUsesKeep` in the Claude beta Messages API is a small object with two fields. The `type` field is the fixed string `"tool_uses"`, and `value` is a number whose minimum is 0. Zero is therefore a valid `value`, while a negative number such as -1 falls below the minimum. Neither field is marked optional. Note that the `type` string is the plural `"tool_uses"`, which differs from the `"tool_use"` type on tool use blocks. An object at the minimum looks like this:

```json
{
  "type": "tool_uses",
  "value": 0
}
```